Porting the log checks of the MCP tunnels quickstart from a Mac or Linux shell to Windows changes only what follows the pipe. MCP tunnels are in research preview on Claude Platform. The proxy check on macOS or Linux reads:

```bash
docker compose logs mcp-proxy | grep "route configured"
```

The `cloudflared` logs are searched the same way for `"Registered tunnel connection"`. In Windows PowerShell, keep the service names and search strings, and replace `grep` with `Select-String`, as in `docker compose logs cloudflared | Select-String "Registered tunnel connection"`.